**Q: I figured any recent eval score works as the "before" number for our preserved-thinking migration on Claude Fable 5.1. Is there a catch?**

There is one. An existing score is a clean baseline only if the runs behind it received no 400 errors from the preserved-thinking check. That Claude API check compares each `thinking` block's `signature`, which records the system prompt, tools and messages before the block, against the conversation you send back, and a mismatch can fail the request.

In the three-arm validation protocol, that existing score serves as Arm 1, the current harness with no new run. Arm 3, the fixed harness, has to land within noise of it. Look through the earlier runs for 400s from this check before trusting the number. If you find any, the score is not a clean baseline.